# Code review: a script that relies on `claude --continue`

This shell script runs Claude Code non-interactively with `-p` and then tries to reopen the same session:

```bash
claude -p "summarize the failing tests"
claude --continue
```

**Comment 1: line 2 won't find line 1's session.** Claude Code leaves sessions created with `claude -p` out of `claude --continue` and out of the session picker. The same holds for Agent SDK sessions and for sessions whose first prompt was a `/loop` command. For a non-interactive follow-up, use the form that includes `-p`, SDK, and `/loop` sessions:

```bash
claude -p "summarize the failing tests"
claude -p --continue "now propose fixes"
```

To reopen a `-p` or SDK session yourself, pass its ID: `claude --resume <session-id>`.

**Comment 2: line 2 can exit without opening anything.** If the most recent conversation was moved to the background and is still running, `claude --continue` exits with `Your most recent conversation is running in the background` and that session's ID. The ways forward are to attach from `claude agents` or to run `claude --resume` and choose another session. A background session that has finished does open with `claude --continue`, which requires Claude Code v2.1.257 or later.

**Comment 3: one more kind of session gets skipped.** An interactive session started inside another one, such as in a terminal window that Claude opened, is passed over by `claude --continue` in terminals you opened yourself and is absent from the picker there. Resume it with `claude --resume <session-id>`, taking the ID from its transcript file name. A session that wasn't saved can't be resumed.